**Upsert logic for sessions and their messages**

*What keys should my tables use when an activity poll hands back a session I already stored?*

Use `id` at both levels. When an `order_by=updated_at` poll of the Claude Enterprise Compliance API remote session list returns a known session, match on the session `id` (such as `cse_01WpQrStUvXyZaBcDeFgHjK6`) and keep the latest entry.

Next, request its transcript again from `GET /v1/compliance/apps/sessions/remote/{session_id}/messages`. Do this even when `updated_at` equals your stored value, since that timestamp can trail the real activity. Finally, deduplicate the returned messages on their own `id` (such as `csev_01HjKmNpQrStUvWxYzAbCdE2`) so that only new ones are added.